**Listing local sessions via the Compliance API: is it one call per organization?**

No. The list endpoint in Anthropic's Compliance API covers local sessions across the organizations that the key may read, and its path contains no organization identifier:

```
GET /v1/compliance/apps/sessions/local
```

The scope comes from the key. If the key may read several organizations, the listing spans those organizations, and it is limited to the ones the key has permission to read. A local session here means a session that a user ran on their own computer in a Claude app while signed in with their organization account.